**Having Claude Code watch a pull request and push fixes**

Failing CI and reviewer comments on a pull request can be handed to a cloud session that monitors the PR and pushes fixes. In Claude Code you start that session with `/autofix-pr [prompt]`, provided you have the `gh` CLI and access to cloud sessions. The branch you have checked out decides which PR is watched, because detection runs through `gh pr view`. Switching to another PR's branch first is therefore how you target that PR.